The Claude Cookbook notebook "Memory & context management with Claude Sonnet 4.6", published May 22, 2025, listed five models as supporting the memory tool (`memory_20250818`), the file-based tool for cross-conversation learning:

- Claude Opus 4.1 (`claude-opus-4-1`)
- Claude Opus 4 (`claude-opus-4`)
- Claude Sonnet 4.6 (`claude-sonnet-4-6`)
- Claude Sonnet 4 (`claude-sonnet-4`)
- Claude Haiku 4.5 (`claude-haiku-4-5`)

The notebook's own examples default to `claude-sonnet-4-6`.